**Showing non-git changes in Claude Code**

A working copy under a system other than git can still appear in Claude Code's changes pane if two hooks cooperate: a mod's `vcs.detect` identifies the system and a `vcs.diff` responds for it. File rows come from a stat-only answer, hunks are requested by path, and git is the fallback when no hook answers. Every 30 seconds and after each turn, the visible pane checks the copy's `revision`. Names, label and reason are stripped of invisible characters, and an `unknown` produces `Diff unavailable` plus its reason. The `diff` mod behind `/diff` does this reading.